**Microsoft Foundry treats fast mode as its own model**

Microsoft Foundry, selected with the `foundry` inference provider in self-hosted Claude Managed Agents, offers fast mode through a separate model. All requests sent to that model run in fast mode and are priced above the standard rate. Avoid setting `fast_supported` (the model-entry flag that lets the server accept fast mode) on the standard `claude-opus-5-5` model: doing so makes every turn fail for agents that request fast mode.